A bakery owner who runs her own website sits in front of an empty prompt box. She has several wishes, including online orders, a fresher look, a staff page and a general checkup, but she doesn't know how to phrase any of them for Claude.

The marketplace listing for the Build with WordPress plugin suggests four example prompts that she can borrow:

- "I need a custom block that displays team member cards"
- "Help me plan a WooCommerce store for my bakery"
- "I want my site to feel more modern and clean"
- "Check my site for accessibility and performance issues"

Each is a plain request. That wording is enough because, with this plugin, asking Claude to build WordPress projects activates the right skills automatically. She can begin with the WooCommerce store prompt exactly as written.